**Q: Code review flagged a leftover `speed: "fast"` in a request template we're porting from Claude Opus 4.8 to Claude Fable 5.2. It never worked before, so is it harmless?**

That line now has a cost. Claude Opus 4.8 has no fast mode and answers `speed: "fast"` with an error. Claude Fable 5.2 supports fast mode in Messages API requests, so the same request can run in fast mode and be charged at fast mode prices. If you don't want that, delete `speed`. If you do want it, check what to send on your platform first. Templates that never set `speed: "fast"` need no edit, because fast mode is opt-in. In Claude Managed Agents, remove `speed: "fast"`.